**Why does my `WARN` filter match nothing, and why do some gateway log lines lack `severity`?**

*I set `CLAUDE_GATEWAY_LOG_FORMAT=json` on our Claude apps gateway. My exact match on `severity` equal to `WARN` never fires, and a lot of lines have no `severity` at all. Is this broken?*

Both are expected. In the JSON format (Claude Code v2.1.319 or later on the gateway server), `severity` holds the log level in capital letters, such as `INFO` or `ERROR`, with one exception in spelling: `warn` appears as `WARNING`. Change your filter to match that word.

The lines without `severity` are audit events. They share stderr with the operational log, but the JSON setting leaves them as they were. An audit event carries `ts` and `evt` and has no `severity` field.